**Why organization `.mcpb` and `.dxt` files may not start under a plugin allowlist**

In Claude Desktop on 3P, a Code session with an allowlist for plugin MCP servers keeps loading the organization's managed servers and the servers from the organization plugins directory. That allowlist is the `allowedPluginMcpServers` key. If the directory's `.mcpb` and `.dxt` files fail to start, one setting to check is `isLocalDevMcpEnabled`, because a value of `false` alongside the allowlist keeps those files from starting.